A second run is mandatory in the model × effort walk, Claude's eval-driven cost search over tier and effort pairings called cells, whenever a cell about to become incumbent clears the quality floor by less than the noise bar. The incumbent is the passing cell whose cost prunes the rest of the search, and the noise bar is the measured swing between repeats. One repeat can mislead: a configuration that passed a frontier-hard eval by a single point later drew 6 of 20 with nothing changed.